A technical writer is new to Claude Code in VS Code and keeps a sticky note of commands that start with a slash, because she cannot remember what each one does.

The Slash commands dialog in the Claude Code extension for VS Code can replace the note. Claude Code 2.1.336 (December 3, 2026) improved this dialog in the extension's new look so that every command comes with a description of what it does. Typing `/help` brings the dialog up, and `/skills` puts skills at the top of its list:

```
/help
/skills
```

She can use the first to browse commands and the second when she is hunting for a skill. These improvements belong to the new look, so she needs that look and version 2.1.336 or later.